**Do I pick the Claude model when I construct the client in C#? I expected a constructor argument for it.**

You can leave the constructor empty and choose the model on the request. With the Anthropic SDK for C# (version 10 or later of the `Anthropic` package), set the `Model` property of `MessageCreateParams`, the object that describes a message request, to a value such as `Model.ClaudeOpus5_6`:

```csharp
AnthropicClient client = new();

MessageCreateParams parameters = new()
{
    MaxTokens = 1024,
    Messages = [new UserMessageParam("Hello, Claude")],
    Model = Model.ClaudeOpus5_6,
};

var message = await client.Messages.Create(parameters);
```

In this code the `AnthropicClient` receives no arguments, and the model travels with `parameters` alongside `MaxTokens` and `Messages`.